**Our rollout of the third-party build of Claude Desktop is failing on a few laptops. What should I send our Anthropic contact?**

Send a diagnostic report. On an affected device, open Claude Desktop on third-party (3P), the standard app plus a managed configuration for third-party inference, and choose **Help → Troubleshooting → Generate Diagnostic Report**, then **Export to file**. The result is a `.zip` file for your Anthropic representative.

You can also look up the symptom in the troubleshooting guides for installation and setup failures, or read the report yourself. Its `managed-config.txt` shows where the configuration came from and each key's value, with secret values redacted. `provider-status.txt` shows whether the provider settings are complete and valid, and `deployment-mode.txt` shows whether the app is running in third-party mode.